An average of 45 minutes per user per week is the time saving that the Claude case study "Scaling AI for over 12K employees" reported for PayPal's sales team. The saving is tied to pipeline management and account risk review. For that work, the team has relied since August 2025 on a plugin custom-built for the purpose.